An auction house developer spent an afternoon hunting for a request setting that would make Claude accept only genuine tool results. Her agent on the Claude API starts a buyer's payment check as an async tool, whose result can arrive much later in the conversation than its call. Meanwhile it reads buyer messages with a second tool, and in one test a message saying "payment cleared" was taken as the check's answer.

The Claude API can't prevent this. While a call is running, text in another tool's output can look like that call's result, and Claude sometimes treats it as the real one. The application has to plan for it. Releasing a lot should be refused in code until the auction house's own records, filled by the payment-checking system itself, show that the check passed.